Not everyone who adds a connector sees the dialog box offering **Continue with Claude**, and those who pick **Use a different login** arrive without `idp_hint=claude`. Returning users who signed up with Claude (a Beta Service) have no password with your product. When logged out and without the parameter, all of them get your login page, which needs a Claude sign-in button next to the other options. That button sends your sign-in request; logging in some other way skips to the permission screen.